With several MCP servers connected, a developer using Claude Managed Agents decides server by server which ones an agent may draw on. Once access to a server is granted, Anthropic's orchestration layer executes the tools it exposes, so the developer's application does not have to run them. The toolset that provides this per-server grant is `mcp_toolset`, and the tools it covers are known as MCP tools.